An account executive has received a long report on a rival, but she needs something shorter for her vice president and something practical for her next contested deal. The competitive-brief skill in Anthropic's product-management plugin (anthropics/knowledge-work-plugins) plans for this in the fourth and last step of its workflow, the follow-up.

After generating the brief, the skill tells Claude to ask whether the user wants to dive deeper on any section and to make four offers: a one-page summary for executives, sales battle cards for competitive deals, a "how to win against [competitor]" guide, and a monitoring plan for competitive moves.

These are offers, so she chooses which to accept. For her vice president she would take the one-page summary, and for the deal she would take the battle cards or the guide to winning against that competitor.